A freelance app developer has video support running in a car-rental app through Zoom Contact Center, but she has written nothing for the moment a conversation is over. She wants to know what the cleanup should include.

The `build-zoom-contact-center-app` skill, part of the partner-built Zoom plugin in the anthropics/knowledge-work-plugins repository, makes this the seventh and last step of its common lifecycle: end the flow and release resources. It names three things for that step:

- `endChat` or `endVideo`
- `logout`/`logoff`
- uninitialize/release

Her flow is video, so `endVideo` is the ending call that applies, while a chat flow would use `endChat`. Ending the flow is only part of the step, since the skill lists logging out and uninitializing or releasing alongside it.